The computer toolset class and its sibling, the browser toolset class, let a developer run Claude's computer use tool or browser use tool from SDK code. Each class is a beta feature, and Anthropic offers each one in two SDKs: Python and TypeScript. The SDK runs the loop and the checks you configure. The desktop or browser that Claude works in comes from you, through a driver, which is the code that operates it.